**Which AWS actions a Claude GitHub workflow needs on Bedrock**

For a GitHub workflow that calls Claude on Amazon Bedrock, the IAM role is given two invocation actions, `bedrock:InvokeModel` and `bedrock:InvokeModelWithResponseStream`, and two inference profile actions, `bedrock:ListInferenceProfiles` and `bedrock:GetInferenceProfile`. A pair of subscription actions under `aws-marketplace` completes the list. These grants make up the scoped invocation policy that you attach to the role while configuring cloud authentication for Claude Code GitHub Actions with `use_bedrock: "true"`.